**A consultant says our background summarizer has to become append-only before we can adopt preserved thinking. True?**

It isn't required. Without the `compact-2026-09-04` beta (on-demand compaction) on the Claude API, background compaction and keep-tail compaction (summarizing older turns while keeping recent ones) have no append-only client-side form. The sensible path is to measure the scheme your product already has, choose `error` or `drop_block` for `prefix_mismatch_behavior`, and record the decision.

When your own code writes the summary, the history before the kept turns changes. Either remove the thinking from those kept turns or send `drop_block`. A planned drop after your own summary is an accepted use of that setting, unlike leaving it on to mask an edit your code keeps making.